**After a crash, will Claude just rerun the background command that may have caused it?**

*Claude Code crashed while a heavy job was running in the background. I'm hesitant to resume, because I expect it to launch the same job and crash all over again.*

Resuming became more careful about that in Claude Code 2.1.359, released January 5, 2027. The release improved resuming after a crash so that Claude checks whether a background command caused the crash before running that command again. The check comes first and any rerun comes after it. Run `claude --version` before you resume to make sure that your installation isn't older than 2.1.359.